**Q: We've shipped supervisor-style agent systems before and are now considering peer-to-peer ones. What's the main thing that goes wrong?**

A: For collaborative multi-agent systems, where agents coordinate as peers without central control, Anthropic's "Building Effective AI Agents" guide names the key challenge as communication complexity and the unpredictability of emergent behavior. The first part concerns cost: frequent communication between agents increases both computational cost and complexity. The second concerns prediction. Multi-agent systems show emergent behaviors, which are behaviors that arise without specific programming, and small changes can affect how the agents behave in ways that cannot be predicted.